15% is the gap between two estimates of one operation that Claude for Manufacturing uses for flagging when a plant defers the question, and the figure is labelled as not plant-set. Onboarding also asks, in days, "How old can a cost or an actual be before you'd stop trusting it?" In Anthropic's plugin these two settings are the variance-flag threshold and the stale interval.